`type` is the field in a Claude Messages API stream event's JSON data that says what kind of event it is. Its value matches the name that the server-sent event (SSE) itself carries, so an event named `event: message_stop` also has `message_stop` as its `type`. A second field, `index`, belongs to each streamed content block and gives that block's position in the `content` array of the final Message.